# Choosing among `tools`, `allowedTools` and `disallowedTools` in the Claude Agent SDK

The Claude Agent SDK controls tool access in two layers. Availability is whether a tool appears in Claude's context. Permission is whether Claude Code approves a call once Claude makes it. Decide which layer you mean, then pick the option.

**You want only a few built-in tools visible.** Pass `tools: ["Read", "Grep"]`. Those two built-ins stay, every unlisted built-in is removed, and MCP tools, including your custom tools, are unaffected.

**You want Claude limited to your own MCP tools.** Pass `tools: []`. An empty array removes all built-ins.

**You want one built-in gone.** Either omit it from `tools` or list its bare name, such as `"Bash"`, in `disallowedTools` (TypeScript) or `disallowed_tools` (Python).

**You want a tool available but certain calls refused.** Put a scoped rule such as `"Bash(rm *)"` in `disallowedTools`. Bash remains in context, and calls matching the rule as written are denied.

**You want calls pre-approved.** List the tool in `allowedTools`. Its calls are then pre-approved, apart from the calls that no allow rule approves.

| Setting | Layer |
| :- | :- |
| `tools` | Availability |
| `allowedTools` | Permission |
| `disallowedTools` with a bare built-in name | Availability |
| `disallowedTools` with a scoped rule | Permission |

Leaving a tool out of `allowedTools` does not hide it. That option belongs to the permission layer, so calls to an unlisted tool go through the permission flow. Note too that `disallowedTools` is the option that spans both layers, and the form of each entry determines which one it touches.